A café owner in Ohio is low on paper cups and wants to hand off the reorder, while still having the final say on what is bought and spent. In the US, Claude Duet, Anthropic's proactive agent app, can purchase things for a business using Link, Stripe's digital wallet. The purchase has three steps. First, Claude Duet confirms the item with the user. Second, Link asks the user to approve the spend. Third, Claude Duet pays with a virtual card, so the real card number isn't shared. The owner therefore weighs in twice, once on the item and once on the money. There is a second route as well: in the US, Claude Duet can use Shop Pay from Shopify to check out at online stores. Anthropic states both payment options for the US.